**Default effort level**

The default effort level is what Claude uses when a developer supplies no value for effort, the setting that trades response thoroughness against token efficiency. In the Claude Messages API, omitting `output_config.effort` selects the default belonging to the requested model; Claude Sonnet 5, for instance, defaults to `high` on the Claude API. Claude Managed Agents has a fallback level too, applied when `effort` is left unset, and for some models it differs from the Messages API default.